A stable marketing metric can be forecast by extending its trend line, a method called linear projection. Noisy data can be smoothed with a moving average over the last 3-6 periods. Last year's pattern, adjusted for growth rate, gives a year-over-year baseline. Customer counts can be derived from leads and conversion rate through funnel math, and best, expected and worst cases can be laid out through scenario modeling. All five are the simple forecasting approaches listed in the `/performance-report` skill of Anthropic's marketing plugin.